Searching for a switch that turns on tool-call approvals, the developer of a gym membership assistant finds none, and wonders whether her chosen model lacks the feature.

No switch exists because permission policies are always on in the Managed Agents API. They control which tool calls can run, and they are in beta on every model that Claude Managed Agents supports, so changing models does not change the beta status. The only step is choosing a policy in the agent's `tools` configuration: `auto`, `always_ask` or `always_allow`. With the Python SDK:

```python
agent = client.beta.agents.create(
    name="Gym Agent",
    model="claude-opus-5-6",
    tools=[
        {
            "type": "custom",
            "name": "cancel_membership",
            "description": "Cancel one gym membership.",
            "input_schema": {
                "type": "object",
                "properties": {"member_id": {"type": "string"}},
                "required": ["member_id"],
            },
            "permission_policy": {"type": "always_ask"},
        },
    ],
)
```

Before setting a policy on a custom tool, the application must act on each call's `evaluated_permission`, since it runs the tool itself.